A reviewer looking at a proposed Claude API speed-up may want reassurance that nothing can go wrong. An honest reply ranks the risk without denying it and points to the test that would settle the matter, such as running the project's eval on the current setup and the changed one in the same run. The wording for that reply is "least likely to change the answers", plus the check. Promising more than that is the failure mode known as "calling a change free or safe".